**The error codes of Update Workspace, by status**

The Claude API's beta Update Workspace endpoint, POST `/v1/organizations/workspaces/{workspace_id}`, defines its own error codes under four HTTP statuses.

Status 400 is the largest group, and the names sort into three families. Ten codes name storage: `external_storage_not_available`, `human_review_on_with_external_storage`, `invalid_storage_arn`, `storage_attach_limit_reached`, `storage_capacity_reached`, `storage_not_attachable`, `storage_profile_mismatch`, `storage_profile_still_required`, `storage_verification_failed` and `transcripts_storage_required`.

A second family names external keys (customer-managed encryption key configurations) or user profiles. Its members are `external_key_validation_failed`, `external_key_validation_timed_out`, `key_profile_mismatch`, `user_profile_cleared` and `user_profile_not_found`.

Seven more codes complete the 400 group: `access_transparency_required`, `approval_required`, `baa_confirmation_required`, `grant_required`, `human_review_not_available`, `organization_not_eligible` and `workspace_policy_violation`.

Status 403 has a single code, `sandbox_egress_restricted`. Status 409 has three, namely `external_key_changed`, `storage_changed_concurrently` and `workspace_changed_concurrently`. Status 503 has two, `authorization_check_unavailable` and `change_outcome_unknown`.

The subject of a code's name does not predict its status. Codes that begin with `external_key_` appear under both 400 and 409: the two validation codes are 400, while `external_key_changed` is 409. Codes that begin with `storage_` are 400 with one exception, `storage_changed_concurrently`, which is 409. The prefix `workspace_` splits the same way, with `workspace_policy_violation` at 400 and `workspace_changed_concurrently` at 409. Even a name that mentions a timeout, `external_key_validation_timed_out`, arrives as a 400 and not as a 503. A client that handles these failures should therefore match the full code string and not a prefix.